Quantium's implementation strategy for Claude had four parts, as Anthropic's case study lays them out. The first was a clear vision, "every person, every day, powered by AI," with leaders actively demonstrating useful AI applications. The second was practical guardrails, meaning guidelines that enable rather than restrict AI use. Third came skills development, through a capability program that blended hands-on practice with educational programs and tutorials. The fourth was use case development, in which each business unit was encouraged to build specific AI applications to improve its core workflows.